# Version reference: system prompt splitting and recording in Claude Code and the Agent SDK

Two system prompt features depend on which Claude Code version is running. *Splitting* divides a custom prompt into a static block and a per-request block so that the static one can stay cached. *Recording* stores the prompt at a session's first request and reuses it until the session is compacted.

| Claude Code version | What it brings | Bundled in |
| :- | :- | :- |
| v2.1.265 | An `append` or custom prompt is recorded by default | TypeScript Agent SDK from v0.3.265, Python Agent SDK from v0.2.153 |
| v2.1.275 | CLI split with a marker line | |
| v2.1.334 | Splitting outside the Claude API and Claude Platform on AWS, or with pre-release capabilities off | TypeScript Agent SDK from v0.3.334 |

The v2.1.275 row concerns the `--system-prompt` and `--system-prompt-file` flags. A line holding nothing but `__SYSTEM_PROMPT_DYNAMIC_BOUNDARY__` divides the prompt, and Claude Code cuts at the first such line and drops it. The TypeScript SDK's array form is preferred in SDK code, as it needs no marker line.

The v2.1.334 row covers platforms such as Amazon Bedrock or an LLM gateway, and setups such as `CLAUDE_CODE_DISABLE_EXPERIMENTAL_BETAS=1`.

Recording has two exceptions. Until v2.1.268, sessions that don't fetch feature flags, among them those on Amazon Bedrock, Google Cloud's Agent Platform, and Microsoft Foundry, rebuilt the prompt for each request, and the `snapshot` option, which controls recording, did nothing for them. Bare mode is the other: outside cloud sessions, starting with `--bare` via the SDK's `extraArgs` or with `CLAUDE_CODE_SIMPLE=1` keeps recording off unless you set `snapshot: true`.